**A teardown function with one odd case**

When a seasonal pop-up shop closes, a retail-analytics tool removes everything it set up for that shop. The developer wrote one generic routine that issues a delete for every object type, and cannot work out which grant the agent step requires.

There is none to find. On Claude Models on Google Cloud (Anthropic managed), an agent can be archived but not deleted. Its five IAM permissions are `agents.create`, `agents.get`, `agents.list`, `agents.update` and `agents.archive`. The agent step should call:

```
POST /v1/agents/{agent_id}/archive
```

Sessions, environments and vaults offer both choices, each with an `archive` and a `delete` permission. Their delete routes are `DELETE /v1/sessions/{session_id}`, `DELETE /v1/environments/{environment_id}` and `DELETE /v1/vaults/{vault_id}`. The routine needs `roles/claude.user` or `roles/claude.admin`, because `roles/claude.viewer` can neither archive nor delete.